# Pull request description: give the Anthropic Go client its tracer provider directly

## Summary

This change moves OpenTelemetry configuration for our Anthropic Go SDK client into the client constructor. A tracer provider is the OpenTelemetry object through which spans (records of single operations) are created and passed to an exporter.

## Before

The service registered the provider through the `otel` package and built a client with no options:

```go
otel.SetTracerProvider(provider)
client := anthropic.NewClient()
```

## After

```go
provider := sdktrace.NewTracerProvider(sdktrace.WithSyncer(exporter))
defer provider.Shutdown(ctx)

client := anthropic.NewClient(
    option.WithTracerProvider(provider),
    option.WithOpenTelemetryTracesContentMode(option.OpenTelemetryContentModeContent),
)
```

## Notes for reviewers

Both versions are valid. The Anthropic Go SDK lets a client pick up a provider either from `otel.SetTracerProvider(provider)` followed by a plain `anthropic.NewClient()`, or from `option.WithTracerProvider(provider)` passed to one client. We chose the second so that this client's tracing settings are visible in one place.

OpenTelemetry client options can be stacked in a single `anthropic.NewClient` call. The constructor above sets two things for this client, its tracer provider and its traces content mode. The option `option.WithOpenTelemetryTracesContentMode` takes a content mode value, and the value used here is `option.OpenTelemetryContentModeContent`.

Provider construction is unchanged. The console exporter in `exporter` still goes into `sdktrace.NewTracerProvider` through `sdktrace.WithSyncer`, and `defer provider.Shutdown(ctx)` still follows on the next line. Reviewers searching for a package called `sdktrace` should read the import block, where it is an alias for `go.opentelemetry.io/otel/sdk/trace`.